# How to set up Claude Security for scheduled scans

Claude Security is the hosted form of scheduled codebase scanning. Once a GitHub repository is connected, scans run on Claude Mythos 5 in Anthropic's infrastructure, so the organization receives findings without needing access to the model. Each finding is validated before it is reported and carries a confidence rating. Suggested patches are reviewed and applied in Claude Code on the web. The steps below follow Anthropic's AI-native SDLC playbook of August 21, 2026, which lists the feature as a public beta for Claude Enterprise organizations.

**Meet the requirements**

1. Install the Anthropic GitHub App on the target repositories, which must be on cloud-hosted github.com.
2. Enable Claude Code on the Web.
3. Turn on Extra Usage and set a spend limit. Scans are billed on consumption at Mythos 5 rates, so size the limit to how large the repositories are and how many there are.
4. Give premium seats to the people who will run scans.
5. Have an admin switch the feature on at claude.ai/admin-settings/claude-code.

**Start scanning**

6. The security lead connects the repositories and groups them into projects by repo, service or team, so ownership of findings is clear from the start.
7. Run a first full scan of the most critical repositories, including any that other tools or earlier models have already scanned. This scan is the baseline, and it will likely surface findings in code that was considered clean.
8. Set a schedule for each project. Weekly is a sensible default for actively developed services. Where a repository is large or mixed, scope the scan to a directory or branch.